The object returned by `client.files.download(file_id)` in the Anthropic Python SDK offers three ways to get at a Claude Files API file. `write_to_file("output.txt")` saves it to disk, `read()` returns its bytes in memory, and `text()` returns it as text. Both `read` and `text` are methods rather than properties, so they are called with parentheses. Downloads work only for files created by the code execution tool or skills, on SDK 0.124.0 or later.

```python
import anthropic

client = anthropic.Anthropic()

file_content = client.files.download("file_011CNha8iCJcU1wXNR6q4V8w")
file_content.write_to_file("output.txt")
# in memory instead: file_content.read() or file_content.text()
```